Retrying later usually clears up a "service unavailable" response, so the developer of a museum audio-guide chatbot left a retry job running over the weekend. One flagged message was still returning 503 on Monday.

A Safety Cases API message read (a request to read a flagged message) that keeps returning 503 needs a different step. If the workspace has a customer-managed key, check that key, following the CMEK troubleshooting guidance. The museum's workspace has one, so she looks there first.

Platform matters as well. On Claude Platform on AWS, a message that was sent before the workspace started using its safety data bucket can keep returning this error. If the message stays unreadable after the key check, she investigates it another way: through its Transcript in the Case bucket, if the workspace has that bucket, or otherwise through her own logs.